**Sample parity mismatches in Zoom Rivet**

"Sample parity mismatches" is the name the Zoom plugin's Rivet troubleshooting guide, in Anthropic's knowledge-work-plugins repository, gives to the case where following a Zoom Rivet sample exactly still fails in a developer's own environment. The guide lists three checks. Env key names should be normalized to the project's standard. The sample README's assumptions should be reconciled with the current TypeDoc signatures. The module's auth type should be verified for alignment: Client Credentials vs User OAuth vs S2S.